# Which archive request fits your platform?

The Archive Deployment endpoint of Claude Managed Agents (beta) archives a deployment, meaning a configured instance of an agent. The path always ends in `/v1/deployments/$DEPLOYMENT_ID/archive`, but the host and the authentication depend on where you use Claude.

**If you call the Claude API directly,** authenticate with an API key as a bearer token:

```bash
curl https://api.anthropic.com/v1/deployments/$DEPLOYMENT_ID/archive \
    -X POST \
    -H 'Content-Length: 0' \
    -H 'anthropic-version: 2026-10-21' \
    -H 'anthropic-beta: managed-agents-2026-04-01' \
    -H "Authorization: Bearer $ANTHROPIC_API_KEY"
```

**If you use Claude Platform on AWS,** sign the request with SigV4 using AWS credentials, and name the workspace in a header:

```bash
curl https://aws-external-anthropic.$AWS_REGION.api.aws/v1/deployments/$DEPLOYMENT_ID/archive \
    -X POST \
    -H 'anthropic-version: 2026-10-21' \
    -H 'anthropic-beta: managed-agents-2026-04-01' \
    --aws-sigv4 "aws:amz:$AWS_REGION:aws-external-anthropic" \
    --user "$AWS_ACCESS_KEY_ID:$AWS_SECRET_ACCESS_KEY" \
    -H "x-amz-security-token: $AWS_SESSION_TOKEN" \
    -H "anthropic-workspace-id: $ANTHROPIC_AWS_WORKSPACE_ID"
```

**If you use Google Cloud (Anthropic managed),** place the project and workspace ID in the URL and use a `gcloud` access token:

```bash
curl https://claude.googleapis.com/v1/projects/$ANTHROPIC_GOOGLE_CLOUD_PROJECT/locations/global/workspaces/$ANTHROPIC_GOOGLE_CLOUD_WORKSPACE_ID/invoke/v1/deployments/$DEPLOYMENT_ID/archive \
    -X POST \
    -H 'Content-Length: 0' \
    -H 'anthropic-version: 2026-10-21' \
    -H 'anthropic-beta: managed-agents-2026-04-01' \
    -H "Authorization: Bearer $(gcloud auth application-default print-access-token)"
```

Three headers are defined for the endpoint, and each is optional: `anthropic-version` is a string, `anthropic-beta` is an array of AnthropicBeta values, and `anthropic-workspace-id` is a string. All three commands above send the first two with identical values. Only the AWS command sends `anthropic-workspace-id`; the Google Cloud command identifies the workspace by path, and the direct command names none. None of the three requests has a body.